`replyToMode` governs threading in the Claude Code Discord plugin when a long response is split into several chunks. It has three values. With `first`, the default, only the first chunk is threaded under the inbound message. With `all`, every chunk is threaded. With `off`, all chunks go out as standalone messages. Like other delivery keys, it is changed through `/discord:access set <key> <value>`.